Marisol maintains a Go back-office tool that stores user profile IDs from the Claude API. For each profile, she reads and changes the Google-provider settings with hand-built `net/http` requests, and she keeps mistyping the long URL.

The Anthropic Go SDK (anthropic-sdk-go) covers both operations with beta methods under `client.Beta.UserProfiles.Providers.Google.DataControls`. `Get` reads a user profile's Google data controls with GET /v1/user_profiles/{user_profile_id}/providers/google/data_controls. `Update` changes them with a POST to the same path. Each method takes the user profile ID as a string and returns `*anthropic.BetaGoogleManagedDataControls` and an error, so one piece of handling code serves both results.

```go
// client is an existing SDK client
var query anthropic.BetaUserProfileProviderGoogleDataControlGetParams
current, err := client.Beta.UserProfiles.Providers.Google.DataControls.Get(ctx, userProfileID, query)

var params anthropic.BetaUserProfileProviderGoogleDataControlUpdateParams // fill in first
updated, err := client.Beta.UserProfiles.Providers.Google.DataControls.Update(ctx, userProfileID, params)
```